**Q: Harvest plugin for Claude: which listed tools cover timers and time entries?**

Four of the tools listed for the Harvest plugin for Claude deal with time tracking: `get_running_timer`, `get_time_report`, `list_time_entries` and `delete_time_entry`. Going by their names, `get_running_timer` concerns the timer that is currently running and `get_time_report` concerns time reports, while `list_time_entries` and `delete_time_entry` work with time entries. Like the rest of the plugin, these tools act as the signed-in person and are limited to what that person's Harvest role and permissions allow, so a member cannot use them to read another member's time.